**Running Claude agents in a company's own cloud or on-premise**

A company that wants agents working directly in its code and internal systems, and wants to run those agents on its own cloud or on-premise infrastructure, can ask its Anthropic account team for access to a private beta. That beta was announced by Anthropic on November 12, 2026, and the offering is called self-hosted Claude Managed Agents.